`signature` does two jobs for a thinking block, the part of a Claude API response that carries Claude's reasoning. It lets the API confirm that Claude wrote the block, and it lets the API restore the reasoning on later requests, because it holds the complete thinking in encrypted form. Changing `display`, the setting for visible thinking text, leaves the signature the same. The value is opaque: application code should neither parse it nor assume a particular length.